**Binary rules cover child processes in OpenShell 0.1.2**

An NVIDIA OpenShell 0.1.2 network rule lets a process use its endpoints when that process or any ancestor is a listed binary, even with `require_binary_identity:true`. The openshell-policy reference (anthropics/claude-quickstarts) tested a rule allowing only `/usr/bin/bash`. curl connected as bash's child and as a grandchild through `sh`. It was denied when run directly, under `sh` alone, and after bash `exec`ed it.

```
bash -c 'curl ...; true'   # child of bash: allowed
bash -c 'curl ...'         # bash execs the lone command: denied
```

So the `claude_managed_agents` routes serve the agent's shell as well as `ant`. Containment proofs still hold, since both sides read `binaries` alike.